Giving each model in a route its own fixed prompt can break preserved thinking on the Claude API. As observed on 2026-12-16 in `"error"` mode, moving from Claude Sonnet 5.5 to Claude Opus 5.5 that way returned a 400 on the switch. A re-rendered `system` or `tools` that persists into later requests on the model that produced the `thinking` blocks is likewise a prefix break. Re-rendering is permitted only when a new conversation starts, when the user invokes a reset, or on a post-compaction request carrying no thinking blocks. Those are the declared boundaries, and a model switch is not among them.